**Does my workflow need any special GitHub permission to run Claude Code Action with OIDC? I think I saw something about id-token.**

You remembered correctly. A GitHub workflow that runs Claude Code Action with OIDC (OpenID Connect) authentication has to grant `id-token: write`. The action's example workflows for AWS Bedrock, GCP Vertex AI and Microsoft Foundry all include it, each with a comment marking it as required:

```yaml
permissions:
  id-token: write # Required for OIDC
```

Since those three providers use OIDC exclusively in Claude Code Action, the permission is needed whenever you set `use_bedrock`, `use_vertex` or `use_foundry` to `"true"`.